# Data Controls on the Claude Platform

Anthropic's Claude Platform page (claude.com/platform/api) groups three items under controls and safeguards for customer data. They address three separate questions: whether data is used for training, whether it is retained, and where it is held.

**Training.** According to Anthropic, customer data from commercial deployments is not used to train Claude by default. The statement has two qualifiers: it describes a default, and it applies to commercial deployments.

**Retention.** Enterprise Frontier Safeguards is an offering for eligible customers. It provides the privacy of zero data retention, abbreviated ZDR, and pairs that privacy with safeguards for detecting misuse, which Anthropic calls state-of-the-art. Eligibility is a condition of the offering, so a customer cannot assume that it applies to every account.

**Location.** Residency covers two distinct choices that a customer makes on its own cloud provider. One is where data is stored, and the other is where requests are processed. Regions are available in Asia-Pacific, Canada, Europe, and the United States.

Administrative controls sit alongside these three items. The Claude Platform includes what Anthropic calls a "command center," with analytics and controls built in, divided into areas named Build, Deploy, Monitor, and Manage. Build is for prototyping prompts, uploading skills and files, and configuring agents. Deploy runs agents on hosted environments with vaults and memory. The other two areas concern oversight: Monitor tracks usage, cost, caching, and rate limits by model and by API key, while Manage controls API keys, members, token limits, and security, with those controls set per workspace.